**Why a screenshot rarely works as proof for Anthropic's CVP**

A screenshot of a certificate or a link to a LinkedIn profile usually falls short as proof of security credentials. What speeds up review is a record that Anthropic can confirm on its own: an entry in a public registry, a listing in a certification directory, or the page of the body that issued the credential. If no such page exists publicly, the complete, dated document should be uploaded instead. This guidance applies to applications for the Cyber Verification Program (CVP), Anthropic's access program for verified security professionals.